Halfway through the sleeve instructions, a sweater pattern generated for a knitting marketplace simply stops. The Claude Messages API response shows a `stop_reason` of `max_tokens`, meaning the output limit was reached.

The developer can continue the response by sending another request. In this Python pattern, `messages` is not extended but rebuilt on every attempt with three entries: the original prompt, an `assistant` message containing all text gathered so far, and a `user` message asking for more.

```python
if response.stop_reason == "max_tokens":
    messages = [
        {"role": "user", "content": prompt},
        {"role": "assistant", "content": full_response},
        {"role": "user", "content": "Please continue from where you left off."},
    ]
```

Here `full_response` is the string that each reply's text is added to. The pattern can drop text when the request enables Resumable Messages (beta), because `content` then leaves out the incomplete block. Those requests should resume the turn instead.